Each new agent memory document is reported in the Claude Compliance API feed with tagged IDs for the memory, its store and, optionally, its version. An ID like "mem_01HX..." in `memory_id` names the memory, and one like "memstore_01HX..." in `memory_store_id` names the store that contains it. An ID like "memver_01HX..." in `memory_version_id`, which is optional and may be null, names the version the creation produced and ties the event to version history. `GET /v1/compliance/activities` returns this event as a `PlatformMemoryCreated` object of type `platform_memory_created`.